**Why EFS eligibility follows control of Claude**

Eligibility rules for Enterprise Frontier Safeguards (EFS) become easier to remember once you ask who chooses the purpose that Claude serves. A business that builds on Claude either hands that choice to its own customers, known as end customers, or keeps it inside the product.

Take a coding assistant that accepts any request and returns the code Claude writes. Its users hold something close to general API access. They decide what Claude is used for, and the offering is called promptable. That is the reason eligibility is checked for each of them: every end customer of a promptable offering has to be eligible for EFS when the business first serves them with EFS. Zero data retention (ZDR), which a business can offer on certain models, carries the same rule for its own eligibility.

Now take a fraud check. A person completes a purchase and sees one of two results, "approved" or "declined." The person writes no instructions and receives no free-form output, so both sides are limited. Here the product determines Claude's use, and the offering is non-promptable. Limiting only the instructions, or only the output, would also qualify, as long as the limit is reliable.

The practical gap appears when one company offers both with EFS on Claude Platform. The coding assistant could serve only eligible end customers with EFS. The fraud check could serve others as well.

People who fail the eligibility test can still use the coding assistant. The company can serve them under standard data retention and human review instead of EFS or ZDR.